**Q: What "connected" line should my script wait for from `ant beta:sessions:events stream` before it messages a Claude Managed Agents session?**

There isn't one. The `ant` CLI prints nothing at the moment the stream connects, so your script has no signal to watch for. Timing still matters, because the stream carries only events emitted after it opens, and anything earlier never arrives on it. Open the stream first, pause briefly, and send the kickoff message last:

```sh
exec {stream}< <(ant beta:sessions:events stream --session-id "$SID" --format jsonl)
sleep 1
ant beta:sessions:events send --session-id "$SID" \
  --event '{type: user.message, content: [{type: text, text: "List the open TODOs"}]}'
```

Without the `sleep 1`, an event sent too soon can still be missed even though the stream command started first. This pattern needs `ant` 2.14.1 or later.